A developer building a coding helper for web scrapers notices answers getting worse as sessions grow long. He wants older discussion condensed once a conversation hits about 100,000 input tokens, and he would prefer not to write the counting and summarizing logic himself.

Threshold compaction on the Claude Messages API does this. It is a beta feature that summarizes older context inside an ordinary request when input tokens reach a trigger. The default trigger is 150,000 input tokens, and a `trigger` object sets another value. With the Python SDK:

```python
response = client.beta.messages.create(
    betas=["compact-2026-01-12"],
    model="claude-opus-5-6",
    max_tokens=16000,
    messages=messages,
    context_management={
        "edits": [
            {
                "type": "compact_20260112",
                "trigger": {"type": "input_tokens", "value": 100000},
            }
        ]
    },
)
```

The call goes through `client.beta.messages.create` with the `compact-2026-01-12` beta. Here the trigger's `type` is `input_tokens`, and its `value` is the threshold of 100000.